`python` is the second item included in the MSApps Python LSP plugin, a Claude marketplace plugin from MSApps for Pyright-based Python code intelligence. The listing marks it "Runs on your computer", so this component executes on the user's own machine. It sits alongside the plugin's `python-lsp` skill, which tells Claude when to seek semantic information about Python source.